**Q: My audit script assumes that deleted Claude API keys vanish from the Admin API's key list, but they keep showing up. How do I tell them apart?**

Deleted keys stay in the results, so read the `status` field. The Admin API, which manages a Claude organization, keeps a deleted key in List API Keys and marks it `status: "archived"`. Disabling and re-enabling show up in the same field:

| What happened to the key | `status` |
| --- | --- |
| Disabled | `"inactive"` |
| Re-enabled | `"active"` |
| Deleted | `"archived"` |

Have the script treat `"archived"` as deleted, which is permanent, and `"inactive"` as disabled, which can be undone.